Rafael's survey tool asks for a team name and puts "click here to register" with a web address in the field's text. Testers report that their application shows the address as plain, unclickable text.

The application is following the Model Context Protocol (MCP), version 2026-07-28. Rafael's server uses elicitation, which asks users for input in either form mode (structured data) or URL mode (a visit to an external address). Servers SHOULD NOT include URLs intended to be clickable in any field of a form mode request. Clients, for their part, SHOULD NOT render URLs as clickable in any field of an elicitation request, except the `url` field of a URL mode request.

If the client supports URL mode, Rafael can send the registration address there. That `url` still carries restrictions: the client must show it in full, obtain explicit consent and open it securely.